`GoogleCloudBackend`, from the package `com.anthropic.googlecloud.backends`, connects the Java SDK to Claude Models on Google Cloud (Anthropic managed), the Anthropic-operated Claude API reached through a Google Cloud project. The client is in beta. The project needs `com.anthropic:anthropic-java` and `com.anthropic:anthropic-java-google-cloud`, both at the same latest version. The backend is passed to the client builder:

```java
AnthropicOkHttpClient.builder()
    .backend(GoogleCloudBackend.fromEnv())
    .build()
```